**Seeing which MCP resources are available in Claude Code**

To find out what resources your connected MCP servers offer, look in the same menu that suggests files while you write a Claude Code prompt. It covers every connected server, and it matches resource paths with fuzzy search. You open it by typing `@`, and the reference you insert is called an @ mention. Runs started with `claude -p` are different, because they leave such a mention as ordinary text.